**Plugin catalog lives in the system prompt, single dispatcher tool executes everything. User installs a plugin mid-session. How do I tell Claude Mythos 5.2?**

Tell it in an appended message, and keep the system prompt fixed. Something like "You can now call X" is enough of a pattern, and removals are announced the same way.

Claude Mythos 5.2 has preserved thinking, so the Claude API checks that the `system` prompt, tools and messages before a replayed `thinking` block are unchanged. With one generic dispatcher, the `tools` array stays constant, which makes the design look safe. The callable tools are named in the prompt, though, so adding or removing a name there is a system prompt edit, and the earlier reasoning is dropped or the request fails.